**Q: If I put an API key into an @Claude identity profile, my understanding is that it goes to the session's tools and people won't see it in the chat. Have I got that right?**

You have. Credentials in an @Claude identity profile are scoped to the session and are not visible in chat, according to the `config-guide` skill of the `claude-tag-troubleshoot` plugin.

An identity profile is a named, reusable bundle of policy, and its credentials are secrets that the profile injects for the session's tools. Two examples are an API key for an MCP server and an OAuth token created by a connection.